**`GetAccount'sFaxLogs` and `Getuser'sfaxlogs` (Zoom Phone API)**

`GetAccount'sFaxLogs` and `Getuser'sfaxlogs` are the Zoom Phone API operations that return fax logs, and both IDs contain an apostrophe. The first gets the fax logs of an account. The second gets the fax logs of one extension, identified by `extensionId`, even though its ID says "user". Both appear in the Fax tag of the partner-built Zoom plugin's Phone reference.

```
GET /phone/fax/logs                           GetAccount'sFaxLogs
GET /phone/extension/{extensionId}/fax/logs   Getuser'sfaxlogs
```